When every request to Claude and any agent loop are code that the developer writes, the developer is working with the Messages API, one of two ways to build with Claude. That is the approach taken throughout the lessons of the Claude Academy course on giving Claude the right context, whose Python examples show how to fit files and search results in Claude's context window.